Three problems land on Fatima's desk at a hotel software vendor before lunch. The live reservation system is offline, a key hotel chain cannot run its billing, and a report prints incorrectly unless staff use a longer route. She has to say how urgently each needs attention.

Anthropic's customer-support plugin answers this through its customer-escalation skill, which uses three severity levels. Critical means production down, data at risk, a security breach, or multiple high-value customers affected, and it needs immediate attention. High means major functionality broken, a key customer blocked, or an SLA (service-level agreement) at risk, and it needs same-day attention. Medium means a significant issue with a workaround, where the business impact is important but not urgent, and it needs attention this week.

Fatima marks the outage Critical, the blocked hotel chain High, and the report problem Medium.